# Bringing Public Sequencing Data into nf-core Pipelines

Anthropic's knowledge-work-plugins repository on GitHub contains a bio-research plugin, and one of that plugin's skills is nextflow-development. Among the skill's reference documents is GEO/SRA Data Acquisition, which explains how to download raw sequencing data from NCBI GEO/SRA and prepare it so that an nf-core pipeline can run on it.

The workflow is intended for three situations: reanalyzing a published dataset, validating findings, and comparing results against public cohorts.

The guide divides the work into five steps:

1. Fetch study information.
2. Review sample groups.
3. Download FASTQ files.
4. Generate a samplesheet.
5. Run the nf-core pipeline.

Steps one and two happen before any sequencing data is transferred. They establish what a study contains and how large it is, so that the researcher can choose what to download.

Steps three and four turn that choice into pipeline input. FASTQ files, which hold the raw sequencing data, are downloaded with parallel transfers, and the download supports auto-resume. The samplesheet is the file that describes the downloaded data in a form compatible with nf-core pipelines. Generating it involves three operations: mapping SRR accessions to the files, pairing the R1 and R2 read files, and assigning conditions to the samples, such as treated and control in a drug study.

Once the samplesheet exists, data acquisition is finished and nf-core pipeline execution begins. At that point the work continues with Step 1 of the nextflow-development skill's main workflow.